**A traced client and an untraced client in one Ruby program**

Some Claude API calls in a Ruby program may be worth tracing with OpenTelemetry while others are only noise in the trace, such as a throwaway test prompt. The Anthropic Ruby SDK handles this with two clients. One is created with its tracing settings in a hash. The other has tracing turned off, which takes a single constructor argument: `open_telemetry: false`.

```ruby
client = Anthropic::Client.new(open_telemetry: {tracer_provider: OpenTelemetry.tracer_provider, traces: {content_mode: :content}})
quiet_client = Anthropic::Client.new(open_telemetry: false)
```

Calls that should stay out of SDK tracing go through `quiet_client`.